"It failed" is all that a backend engineer heard about last night's checks on the checkout page. He cannot fix a bug from two words. He needs to know what broke and how to see it happen again.

When the tests were run by Qlane, the Claude marketplace connector that runs an app and tests it in a real browser, he can read what the run found. According to Qlane's listing, each failed case comes with three things:

1. What went wrong.
2. The steps to repeat it.
3. Its evidence.

He asks in the conversation for the findings of that test run, picks the failed checkout case, and follows the listed steps to reproduce the problem before changing any code.